**`input.taskId` is sometimes undefined on TaskUpdate**

*Odd one: Claude's `TaskUpdate` calls succeed, yet in my Agent SDK stream `taskId` is occasionally missing. Shouldn't the stream show the validated input?*

The stream shows the input exactly as the model emitted it. Before running the tool, Claude Code fixes some near-miss key names: `id` or `task_id` becomes `taskId`, and `active_form` becomes `activeForm`. That correction never makes it into the streamed `tool_use` block, which explains why a call can work while your code sees a different key. Read `TaskUpdate` fields with fallbacks. In the TypeScript Claude Agent SDK:

```typescript
const taskId = input.taskId ?? input.id ?? input.task_id;
```

The Python equivalent:

```python
task_id = block.input.get("taskId") or block.input.get("id") or block.input.get("task_id")
```